**Decision guide: which Claude plan fits an organization**

Anthropic offers organizations three Claude plans: Team, Enterprise (self-serve) and Enterprise (sales-assisted). Three questions narrow the choice.

*Does the group need shared work and central control?* If so, the individual plans (Free, Pro, Max and Ultra) are ruled out. Claude Motion, Claude Tag, Enterprise search, and project sharing and collaboration appear only on Team and Enterprise. The individual plans also have none of the security and administration features listed for them, and no organization-level spend controls. Team and both Enterprise plans include single sign-on (SSO), domain verification, restricting org creation, central billing and administration, admin controls for remote and local connectors, enterprise deployment of the Claude desktop app, usage analytics, organization-wide skills deployment, setting org instructions and spend controls.

*Is any Enterprise-only feature required?* Team lacks the following, which both Enterprise plans have:
- Claude Security
- Domain capture, and migrating accounts using your domains
- Role-based access
- SCIM (System for Cross-domain Identity Management)
- Audit logs and the Compliance API
- Custom data retention controls
- A HIPAA-ready offering
- Inference hooks

*Does the purchase call for partnership terms?* Six items belong to sales-assisted Enterprise alone: AWS Marketplace availability, consultation, tiered incentives on committed spend, trials, customer success support at certain spend thresholds, and invoicing with net terms. Neither Team nor self-serve Enterprise offers them.